A failure inside streaming or middleware code tears down the response the caller is receiving, which makes those the places where tolerating unknown data matters most. New enum members, union variants and fields keep arriving from the API, so known cases get handled and unfamiliar ones pass along unchanged. Only permission and security decisions differ: there, a value the SDK version doesn't recognize counts as a denial. This rule for contributors is written in the `CLAUDE.md` file of `anthropic-sdk-typescript`.